**Continuing a long conversation from a summary**

When an agent's conversation has grown long, the developer wants the work to carry on with as little loss in performance as possible. One way to achieve that is to condense what the context window holds into a high-fidelity summary and let the agent proceed from there. This strategy is compaction, available in Anthropic's API as server-side compaction. It differs from tool-result clearing, which drops old re-fetchable tool output, and from memory, which writes notes to persistent external storage.